**Q: I opened a pull request during a Claude Code session last week and now reviewers have comments. How do I get back to the session that goes with that PR?**

Use the `--from-pr` flag, which was added in Claude Code 2.1.27. It resumes sessions linked to a specific GitHub pull request, and it accepts either the PR number or the PR URL.

The link between session and pull request can be made for you. Since 2.1.27, sessions are automatically linked to PRs when those PRs are created via `gh pr create`. If that command created your pull request on 2.1.27 or later, pass its number or URL to `--from-pr`.